**I'm building my MCP server on a framework rather than a hosted identity vendor. Do any frameworks take enterprise identity grants directly?**

Two are documented as accepting ID-JAGs, the Identity Assertion JWT Authorization Grants that an enterprise identity provider issues in MCP Enterprise-Managed Authorization.

Cloudflare's `workers-oauth-provider` accepts them through its `enterpriseManagedAuthorization` option, which has been present since version 0.7.0 and is experimental. FastMCP accepts them in version 4.0 and later, where the support is in beta.

Both carry a pre-release label, so weigh that when choosing one. These two are examples and not a complete inventory: a framework that isn't named may still support the role, because only documented support is recorded.